**Payload shape for Claude's `user_profile.enforcement_action_opened` webhook? I need a test fixture.**

Here is an example of this organization webhook event (beta, Claude API):

```json
{
  "type": "event",
  "id": "whe_4f2a9c1e7b3d5a8f0e6c2b9d1a7f3e5c",
  "created_at": "2026-10-15T17:02:41Z",
  "data": {
    "type": "user_profile.enforcement_action_opened",
    "id": "uprof_011CZkZCu8hGbp5mYRQgUmz9",
    "enforcement_action_id": "enac_011CZkZEq4TnWb7xLfRgPm2v",
    "organization_id": "org_011CZkZBj9RsYd3wNcHvKq6t"
  }
}
```

Watch the repeated names. The outer `type` is `"event"`, and the event type sits in `data.type`. The outer `id` identifies the event, while `data.id` is the user profile's ID. `data.enforcement_action_id` identifies the restriction or ban and starts with `enac_`.

User profile events carry IDs only, with neither the action nor the profile included. Delivery of these events isn't live, and Anthropic doesn't send them.